# Troubleshooting: HTTP 502 "injection failed" from a Google connector in Claude Tag

**Applies to:** Claude Tag Google connectors added as a **Custom connector** with a GCP service-account key.

**Symptom.** Claude reports HTTP 502, and the reason begins with this text:

```text
injection failed ("<connection name>")
```

**Background.** For this kind of connector, the Agent Proxy injects the credential at the network boundary, outside the sandbox. To reach Google Workspace data (Drive, Calendar, Gmail, Docs), the service account needs domain-wide delegation, which is configured in the Google Admin console and has an entry listing scopes.

**Cause to check.** Google refuses the token request if the domain-wide delegation entry lacks any one of the scopes that the connector requests. That refusal produces the 502.

**Steps.**

1. Work out which scopes the connector requests. The optional **Scopes** field holds the Google API scopes, for example `https://www.googleapis.com/auth/drive.readonly`. An empty field does not mean that no scope is requested: the connector then asks for `https://www.googleapis.com/auth/cloud-platform`.
2. Open the service account's domain-wide delegation entry in the Google Admin console. If delegation was never configured, configure it.
3. Compare the two lists and add each requested scope that the entry is missing.

**Example.** An admin leaves **Scopes** blank but lists only `https://www.googleapis.com/auth/drive.readonly` in the delegation entry. The connector requests `https://www.googleapis.com/auth/cloud-platform`, the entry does not contain it, and Google turns the request down. With **Scopes** left empty, the entry must list the `cloud-platform` scope.